**Q: Our self-hosted runner image ships with the GitHub CLI. How should `gh` authenticate inside Claude Code sessions?**

Have the runner's wrapper script mint a `GH_TOKEN` for each session. Make it short-lived, least-scoped and issued for the session's creator. This applies to Claude Code self-hosted environments, which run cloud sessions on runners inside your network and are in public beta on Team and Enterprise plans.

With that token, `gh` has whatever access the token grants. Its calls travel outside Anthropic-managed git, the mode where Anthropic serves a session's clone, fetches and pushes, so the runner needs egress to `api.github.com`. One exception applies: behind a self-hosted Agent Proxy, a `GH_TOKEN` in the session doesn't give `gh` access to github.com.